**After a fallback, I'd like to get back to the model I originally asked for. Can I recreate the message thread with identical settings?**

Yes, and the SDK thread helper does exactly that. Send the full conversation in a new create request with `model`, `fallbacks` and the rest of your parameters untouched, keeping the `server-side-fallback-2026-07-01` beta header.

What happens next depends on who answers. If your requested model replies, the Claude API stores the new thread and you can continue it. If a fallback model replies again, nothing is stored, and you send another full create request on the following turn. Sticky routing, which may send later create requests for the conversation directly to the fallback model, can leave you uploading the entire conversation every turn. Message threads are in beta.